**What Skills are used for, and how to keep them efficient**

Skills give Claude specialized capabilities through packaged instructions, code and resources. The Claude Skills Cookbook sorts their common uses into three groups. Financial reporting covers automated quarterly reports, budget variance analysis and investment performance dashboards. Data analysis covers Excel-based analytics with complex formulas, pivot table generation, and statistical analysis and visualization. Document automation covers branded presentations, reports compiled from multiple sources, and conversion of documents across formats.

Whenever such work yields a document, whether Excel, PowerPoint or PDF, retrieval follows one pattern. The skill creates the file during code execution. The response includes a `file_id` for each file created. The developer then has to use the Files API to download the actual content, which can be saved locally or processed further.

For performance, the cookbook offers four tips. The first is progressive disclosure: Skills load in stages, which minimizes token usage. The second is batching, meaning that multiple files are processed in a single conversation. The third is skill composition, in which several skills are combined for a complex workflow. The fourth is cache reuse, where container IDs are used to reuse skills that are already loaded.

Progressive disclosure also appears in the cookbook's troubleshooting advice. When a request fails with `Request exceeds token limit`, the suggested remedies are to use progressive disclosure or to break the large operation into smaller chunks.